A webinar producer tests her company's new Mac app before an event. The Zoom meeting interface appears, but it never gets her into the session. She reports it to the app's developer, who wants a short list of suspects.

The Zoom plugin's Meeting SDK macOS runbook, from the partner-built Claude plugin in `anthropics/knowledge-work-plugins`, includes this case in its fast decision tree. When the UI loads but cannot join, the runbook points to a wrong role, ZAK or password field, or to invalid meeting data.

The developer checks each one. The runbook calls for role-appropriate credentials when joining or starting, so he verifies the role. A ZAK is the credential it names for host start flows when needed. He then confirms that the password and `meetingNumber` are correct and describe a valid meeting.